**Q: A Claude Design sharing event shows `new_scope` as "org". Can I conclude that everyone in the organization can open the link?**

Not from that field alone. On the Compliance API's `design_project_sharing_updated` activity (`GET /v1/compliance/activities`), `new_scope` records only the project's stored setting. "invited" means the link is set for the owner and individually invited members only. "org" means anyone in the project's organization, where the organization's own sharing settings allow org-wide visibility.

Organization-level settings can further restrict who the link actually admits, and changes to those settings are not project events. You may also meet a legacy "public" value, which projects created before link sharing was restricted can report.